With the approved Slack channels already switched on, an organization can shut Claude off in the rest. That preparation matters, because active channels are affected. The work happens once:

1. If read-only mode is on, an organization owner turns it off.
2. The owner disables the default at https://claude.ai/admin-settings/claude-tag/channels/slack, labeled **Enable Claude Tag in Slack**.
3. The owner turns on read-only mode, which stops people from enabling Claude by hand but doesn't block API requests.
4. An audit clears `enabled` wherever a workspace or unapproved channel stores `true`.

The last step uses the beta Claude Tag API, for Claude Enterprise organizations only.